One of Hannah's data analysts is leaving the marketing agency on Friday, and an old reporting bot is being retired the same week. Hannah handles IT, and she wants to know whether the API keys that both of them used will keep working afterward.

If they are personal keys and service account keys from the Claude Console, the answer follows the account. A personal key acts as the user who made it, and it stops working when that user leaves the organization. A service account key acts as a service account, and it stops working when the service account is archived.

For Hannah, the analyst's personal key ends once he leaves the organization. She ends the bot's key by archiving its service account. Any script still running on the analyst's personal key will stop working too, so she looks for those before Friday.